**Q: Is "Claude Tag" the same thing as the project tags we use for cost tracking? And what's a Bundle?**

They're separate things with similar names. Claude Tag is Claude working as a teammate in Slack. Project tags are set on projects and have their own scopes, `read:project_tags` and `write:project_tags` (that API is in beta).

A Claude Tag Bundle is a named set of access that Claude can use in a Slack channel or workspace. Connectors and repositories are examples of what that access can include. On an Enterprise Admin API key, the scopes for Claude Tag and its Bundles are `read:claude_tag` and `write:claude_tag`, which belong to the Claude Tag API.